Under Open Cybersecurity Schema Framework (OCSF) 1.6.0, the mapping for Anthropic Compliance API Security posture activities puts a `system_actor`'s service in `actor.app_name` and the activity `id` in `metadata.uid`. Both targets deserve a second look on newer schema versions. `actor.application` is preferred over the deprecated `actor.app_name` in OCSF 1.9.0. An identifier that comes from the event's origin is held in `metadata.original_event_uid`, with `metadata.uid` meaning the OCSF event's own identifier, in OCSF 1.7.0.